**Q: Ruby dev here. I want my Claude Managed Agents agent to act like a terse code reviewer, and later have it check particular files. Where does each instruction go?**

Split them. The reviewer persona describes how the agent behaves, so it goes in the agent's system prompt. The Ruby SDK spells that field `system_`, with a trailing underscore; the base name is `system`, and the C# and Go SDKs use `System`. A request such as "review these two files" is work to be done, so describe it in a user message. Claude Managed Agents (beta, header `managed-agents-2026-04-01`) treats the two as distinct: the system prompt belongs to the agent, a reusable and versioned configuration referenced by ID at each session start, while user messages carry the task. Some agent setup differs on Amazon Bedrock.